A freelance developer lost the link between her phone and her laptop's Claude Code session during a long afternoon. She kept working in the terminal, reconnected later, and now the session she had been following on her phone is gone from the list. She fears it was deleted.

It was archived. She uses Remote Control, which connects claude.ai/code or the Claude app to a Claude Code session on her machine. After a connection failure, this command reconnects:

```text
/remote-control
```

If compaction rewrote the conversation in the meantime, or she switched conversations with `/resume`, Claude Code archives the server session it was using. Her conversation had been compacted while the connection was down, which triggered the archive. She can still find the earlier session among her archived sessions at claude.ai/code.